The shape of a part can be read from a drawing, a 3D file, a written specification or a reference to an earlier part. The claude-for-manufacturing intake form catalogs these per line under seven types: `drawing_pdf`, `drawing_image`, `drawing_text`, `step`, `other_3d`, `text_spec` and `prior_part_ref`. Alongside its `type`, every item records `name`, `revision` and `source_ref`. When the customer's package holds no geometry whatever, the list is still present but empty. This required list is `geometry_inputs`.